The shape of a tool's output can be documented directly in the tool's description on the Claude API: array or single object, how to parse it, and a sample. A team-listing tool named `get_team_members` describes its output this way:

```
RETURN FORMAT: Returns a JSON string containing an ARRAY of team member objects (not wrapped in an outer object). Parse with json.loads() to get a list. Example: [{"id": "ENG001", "name": "Alice", ...}, {"id": "ENG002", ...}]
```

All three tools in the Claude Cookbook's Python tutorial on Programmatic Tool Calling (PTC), dated November 24, 2025, carry such a passage, labeled "RETURN FORMAT".